**Why `archived_at` matters after adding a project tag value**

Adding a value to a project tag key's list in the Claude API does not bring an archived value back. Any value that the list already contains comes back just as it was, so one that had been archived remains so. The way to detect this case is to read the `archived_at` field of the response. This behavior belongs to the beta Organization endpoint Add Project Tag Value:

```
POST /v1/organizations/apps/project_tag_keys/{project_tag_key_id}/values
```